**Q: Surely the frontier model always costs more per task than Opus? I've ruled out Claude Fable 5.2 for our coding agent on that basis.**

That assumption didn't hold in one comparison on Anthropic's internal agentic-coding benchmark (370 repository tasks graded by their own tests). Effort, the setting that trades cost for intelligence, changed the ordering:

| Configuration, no advisor | Score | Cost per attempt | Attempts per task |
| --- | --- | --- | --- |
| Claude Fable 5.2 at `low` | 88.9% | $1.05 USD | 1 |
| Claude Opus 5.5 at `high` | 88.4% | $1.38 USD | 5 |

Claude Fable 5.2 at `low` scored half a point higher and cost $0.33 less per attempt. Note the uneven sampling: its result is one attempt per task, against five for Claude Opus 5.5 at `high`. Claude Opus 5.5 at its default, `medium`, was still cheaper, at $0.84 USD for 86.6%.